# Pattern: a Python guard for `injection_location` payloads

Scripts that provision Claude Managed Agents vault credentials (`client.beta.vaults.credentials.create(...)` in the SDK) benefit from one helper that builds `injection_location`. On an `environment_variable` credential, that object selects whether the secret replaces its sandbox placeholder in request headers, bodies or both.

```python
def location_for_create(header: bool, body: bool) -> dict:
    if not (header or body):
        raise ValueError("enable at least one location")
    return {"header": header, "body": body}

def location_for_update(header=None, body=None) -> dict:
    wanted = {"header": header, "body": body}
    return {k: v for k, v in wanted.items() if v is not None}
```

**Why create sends both fields.** Implicit values vary. Omitting the object in an API create enables header and body, while a credential made in the Console is header-only by default. A partial object on create sets the missing field to `false`, so `{"header": true}` yields header-only. Explicit values avoid relying on any of these.

**Why update sends only the changes.** Updates merge field by field. `{"body": false}` switches off body substitution and leaves `header` at its earlier value.

**Why `None` is filtered.** It would serialize to JSON `null`, and the API returns 400 for `null` on either field or on the object. When there is nothing to change, leave the object out.

**What the helper cannot check.** The API also returns 400 when an update would leave both locations disabled. Whether `{"header": false}` does so depends on the stored `body` value: on a header-only credential it fails.

**How to verify.** Responses always include both `header` and `body` with resolved values, so compare them with the intended state after each call.